Before committing a quarter's roadmap, the lead engineer of a veterinary scheduling app writes down what her team needs: a chat assistant for pet owners, a way to list models from code, a long-running agent for clinic onboarding, and a coding assistant for the developers. Everything must go through the company's Google Cloud project.

Claude Models on Google Cloud (Anthropic managed) covers all four. It is the Claude API, run by Anthropic and reached through a Google Cloud project, and it supports the Messages API, the Models API, Claude Managed Agents and Claude Code.

One item on her list shows up neither among the offering's supported features nor under "Features not supported". For that case, she asks her Anthropic account representative whether it's available. To learn which models support a given feature, she reads the Availability heading on that feature's own page.